**`Prompt is too long` in Claude Code**

`Prompt is too long` means that the conversation plus attached files exceeds the model's context window. The wording depends on where you see it. An interactive Claude Code session displays this line:

```text
Context limit reached · /compact or /clear to continue
```

With `DISABLE_COMPACT` set, that line names only `/clear`. In `-p` output and in the transcript, the text stays `Prompt is too long`. Longer forms of the error, such as the one that reports a failed automatic compaction, keep the `Prompt is too long ·` wording.